`DELETE /v1/user_profiles/{id}` affects the Claude API's user profile endpoints and its inference requests differently. Afterward, the user profile endpoints answer `404` for the deleted end customer's ID. Inference requests that carry the ID can keep succeeding for up to about 10 minutes. Past that window, platforms that check the ID on every request reject such requests with a `400`. Whichever platform you use, stop sending the deleted ID.